Months ago, a toy maker's security engineer gave the proxy of the company's Claude Enterprise MCP tunnel a certificate naming just one host, the one for the product-catalog MCP server. Now a developer is adding a route called `auth` so that Claude can reach the private login server, and he wants to apply it today.

A new route means a new hostname, for example `https://auth.abc123.tunnel.anthropic.com`, and the proxy's server certificate has to cover it. A wildcard certificate, such as the one from the setup component, already would. The toy maker's single-host certificate is another kind, so it has to be renewed with one that also covers the `auth` hostname.

The certificate check comes before the last step. Once it passes, the developer applies the change to the running tunnel stack.